**Q: I've got several clusters configured locally. My assumption is that the Kubernetes MCP Server just picks up whichever kubectl context is current. Correct?**

That's correct. According to its listing in the Claude plugin marketplace, the Kubernetes MCP Server automatically connects to your current kubectl context. It finds your contexts by loading kubeconfig, the configuration file that kubectl uses, and by default it reads that file from this path:

```
~/.kube/config
```

With several clusters configured, the one the server reaches is the one your current context points to, so check which context is active before asking Claude to change anything. The listing also requires that the kubeconfig file be valid and have contexts configured.